An Enterprise Admin API key is the credential that authenticates calls to the Spend Limits API, the Claude Enterprise API for per-member spend limits. The organization's primary owner creates it in claude.ai and picks its scopes, the permissions that decide which endpoints it can call. In a cURL request the key goes in the `x-api-key` header, and the `anthropic-version` header has to be sent with it.